**Parsing and counting differences on Claude Haiku 5.5**

Code from Claude Haiku 4.5 that expects the answer at the very start of a response may meet `thinking` blocks there on Claude Haiku 5.5 (launched October 7, 2026). Token counts for identical text also rise, because this model's tokenizer yields more tokens. The leading blocks come from adaptive thinking, which Claude Haiku 5.5 enables by default. Their text is omitted, and the way to receive it is to set `thinking.display` to `"summarized"`.